To have every Anthropic SDK and `ant` CLI call in one shell carry your Claude organization-admin token, no matter which CLI profile is active, put the token in an environment variable. Clear `ANTHROPIC_API_KEY` beforehand, or the clients will keep authenticating with the key. Once `ant auth login --profile admin --admin` has completed, run:

```bash
export ANTHROPIC_AUTH_TOKEN=$(ant auth print-credentials \
  --profile admin --access-token)
```

The variable that the clients read for this token is `ANTHROPIC_AUTH_TOKEN`.